A non-streaming response under server-side fallback, the Claude API beta that retries refused requests on another model, starts with the `fallback` blocks that mark each handover. The fallback model's content follows them. If the first model refused partway through its answer, the response leaves out what that model had produced, and the fallback model starts without it. The omitted output still appears in `usage.iterations`, the per-attempt usage list, and it is billed.